Some prompts combine sections that change at different rates, such as fixed instructions and background context that is updated more often. To cache those as separate prefix sections in the Claude Messages API, a developer places this marker directly on individual content blocks:

```json
"cache_control": {"type": "ephemeral"}
```

Such markers are explicit block-level cache breakpoints. A growing multi-turn chat has a simpler starting point: the same field set once at the top level of the request, which leaves breakpoint management to the system and is known as automatic caching.